The application for Enterprise Frontier Safeguards (EFS, in beta) covers more than EFS itself. On Claude Platform it includes Enterprise Data Controls. It also includes a data retention exemption for Covered Models, which are the models that require data retention, but only for an organization that already has Legacy zero data retention (Legacy ZDR).